The code exchange response in Linked billing (Claude Platform OAuth, beta) contains up to three values. `connection_id` identifies the connection; keep it with the customer's record so that your back end can end the connection later. `access_token` is the customer's own token. `refresh_token` gets new access tokens, and it appears if you asked for `offline_access` in the scope. One thing is absent: the response does not tell you which Claude organization the customer chose to link.